**Q: Does Claude Haiku 4.5 learn its budget once at the start, or does it get refreshed as my agent works?**

It gets refreshed after each tool call. The Claude API injects an update like this one:

```xml
<system_warning>Token usage: 35000/200000; 165000 remaining</system_warning>
```

Here 35,000 tokens are used out of a 200,000-token window, leaving 165,000. These updates are part of context awareness, which lets the model plan long-running tasks against the space left instead of guessing. They are automatic, and your code never sends the tag. Claude Sonnet 4.5 is the only other model with this feature; it is retired on Anthropic-operated platforms, and partner-operated platforms set their own retirement schedules.